`resources/directory/read` is an optional method defined by SEP-2640, the Model Context Protocol (MCP) Skills Extension, a proposal created 2026-04-23 that has reached Final status. It lets an agent find out what one directory of an Agent Skill holds, for example `templates/` or `scripts/`. The existing `resources/list` method is no substitute, since it enumerates everything the server exposes instead of a single subtree. Servers whose catalogs are large, generated or unenumerable may also offer no meaningful global listing in the first place.